A roofing contractor's Python helper checks conditions at job sites, and its small status panel shows one lookup per turn. The developer assumes that the tool definitions need rewriting to stop two lookups from arriving together.

They don't. The Claude API allows several tool calls per response by default (parallel tool use), and a single `tool_choice` argument in the Python SDK limits that. Tools and messages stay as in a standard tool use request:

```python
client = Anthropic()

response = client.messages.create(
    model="claude-opus-5-6",
    max_tokens=1024,
    tools=[
        {
            "name": "get_weather",
            "description": "Get the current weather in a given location",
            "input_schema": {
                "type": "object",
                "properties": {"location": {"type": "string"}},
                "required": ["location"],
            },
        }
    ],
    tool_choice={"type": "auto", "disable_parallel_tool_use": True},
    messages=[
        {"role": "user", "content": "How is the weather at the Denver and Boulder sites?"}
    ],
)
print(response.content)
```

Because the type is `auto`, `claude-opus-5-6` makes at most one tool call in the response and can still reply in plain text.